# How to review Sections 10.10 to 10.13 of a draft from the clinical-trial-protocol skill

The clinical-trial-protocol skill is installed in Claude Code from Anthropic's life-sciences marketplace:

```bash
/plugin marketplace add anthropics/life-sciences
/plugin install clinical-trial-protocol@life-sciences
```

Its Step 4 instructions, in `04-protocol-operations.md`, state what these parts of a protocol should contain, so a draft can be compared against them.

1. **Confirm the four headings and their lengths.** Claude is instructed to write roughly 30 lines for 10.10 Protocol Deviations, 40 for 10.11 Publication and Data Sharing Policy, 30 for 10.12 Conflict of Interest Policy, and between 20 and 40 for 10.13 Additional Considerations.

2. **Count the disclosable financial interests in 10.12.** The skill lists four. Two carry no dollar figure: compensation to the investigator where any payment is tied to study outcome, and a proprietary interest in the product through patent, trademark, copyright or licensing.

3. **Check the two thresholds.** Equity interest in the sponsor is disclosable when it exceeds $50,000. Significant payments of other sorts are disclosable when they exceed $25,000 annually for services not directly related to the study.

4. **Read 10.13 for study-specific details.** Operational matters that no other part of the protocol covers belong here, for example biospecimen handling or imaging core lab procedures.

5. **Look for emergency procedures where they apply.** The skill lists study team contact information available 24/7, procedures for emergency unblinding, and the management of medical emergencies related to the intervention.

6. **Verify site requirements.** If the study needs special equipment, facilities or certifications, 10.13 should specify them.